**What is this "compaction" span in our Office agents telemetry?**

*I'm new to these traces and saw one turn up in a long Excel conversation.*

`agent.compaction` marks an automatic summarization of the conversation. Office agents fire it when the context approaches the window limit, and your custom OpenTelemetry collector gets one span (SpanKind CLIENT) per summarization. It has five compaction attributes:

- `compaction.pre_tokens`: token count before summarizing
- `compaction.post_tokens`: token count afterward
- `compaction.tokens_saved`: the delta between the two
- `compaction.success`: a boolean
- `compaction.trigger`: currently always `reactive`

Since the trigger has only one value at present, grouping on it won't separate anything. Custom collector export works for Claude Enterprise organizations and for direct-provider deployments (Amazon Bedrock, Google Vertex AI, or a gateway).